Two different needs arise when an organization governs MCP servers in Claude Code: deciding which servers developers may use, and rolling out approved servers to everyone. Claude Enterprise admins handle the first with `allowedMcpServers` / `deniedMcpServers` and the second with `managed-mcp.json`, which distributes pre-approved servers org-wide. Teams using Claude Console/API have no built-in interface for these controls and rely on device management or configuration management tools to distribute them.